A newsroom tool drafts headlines with Claude Opus 5.6. An editor wants the quickest possible output, the finance lead wants the half-price rate for bulk jobs, and the developer hopes to get both on the same requests.

That pairing isn't offered. Fast mode, which gives up to 2.5x higher output tokens per second at premium pricing, is not available with the Batch API, the asynchronous option with a 50 percent discount. The tool can split its traffic: fast mode for live headlines and the Batch API for the overnight archive.

Two other modifiers do apply on top of fast mode prices: prompt caching multipliers and the data residency multiplier. Claude Opus 5.6 fast mode input is $8 per million tokens. A 5-minute cache write at 1.25x therefore costs $10, and US-only inference at 1.1x raises uncached input to $8.80.